Claude Opus 5.6, Claude Opus 4.7, Claude Opus 4.6 and Claude Sonnet 4.6 are listed for threshold compaction on Microsoft Foundry (hosted on Anthropic) and are missing from the list for Microsoft Foundry (hosted on Azure). Support for this Messages API beta, which summarizes older context at a token threshold, therefore cannot be judged from "Foundry" alone; the hosting variant decides whether these four models are covered.